An engineering manager at a travel startup wants Claude's help with reviewing code, handling pull requests and approvals. Her developers use a mix of personal Max accounts and one shared Anthropic API key, and she assumes that either will do.

The relevant Claude Code features are Code Review, PR Steward, and Claude Approvals, and neither of her current setups qualifies. All three require signing in with a claude.ai account on a Team or Enterprise plan. Individual Pro, Max, or Ultra subscriptions don't include them. They also cannot be used with an Anthropic Console API key or from a third-party provider, so routing Claude Code through Amazon Bedrock, Google Cloud, or Microsoft Foundry wouldn't unlock them. To adopt them, the startup needs a claude.ai Team or Enterprise plan, with developers signing in through those accounts.